If a Claude beta has to be enabled on Amazon Bedrock's `bedrock-runtime` endpoint, its name belongs in the request body. Requests from the Anthropic SDK and from the `ant` CLI go to Bedrock's InvokeModel API there, and headers are not where that API looks for betas. The body field it checks is an array of beta names called `anthropic_beta`, such as `"anthropic_beta": ["compact-2026-09-04"]` for the beta that summarizes a conversation.